An agency whose identity provider speaks SAML connects it to Claude for Government by taking the provider's metadata XML and pasting it on the SAML tab; OIDC is supported as the other option. For either protocol, the administrator creates an application in the provider and copies into it the relevant values that the setup wizard shows. This work is done on the wizard's Single sign-on step.